After losing a city contract, the owner of a janitorial company received written feedback with scores, skimmed it, and filed it away. A similar opportunity has now opened, and he plans to start from the one proposal he won.

The grant-rfp-writer skill in Anthropic's Small Business plugin points him back to the rejection, stating that "Losses are more instructive than wins." A debrief, the feedback given on a bid, can locate the weakness precisely. In the skill's illustration, a debrief saying the past performance section scored 12 of 40 tells the bidder exactly what to rebuild. The skill adds that most organizations file the loss and never read it again.

Its method keeps that feedback in reach. Lost submissions are gathered along with won ones, and each is indexed with its outcome and its score or debrief, if there was one.